**Q: I only need last month's Zoom meeting data for a batch job. Surely I don't need a second skill for webhooks or sockets?**

Correct, you don't. The Zoom plugin for Claude covers this case as Pattern 5 in its guide "Retrieve Meeting Details and Subscribe to Events": polling the Reports API, meaning your code asks for data on its own schedule instead of receiving pushed events. The guide lists historical data and batch processing as the uses for it, and it requires the `zoom-rest-api` skill only. It is the one pattern of the five that does not chain into another skill.